When Claude keeps missing a rule in Claude Code, first work out what kind of problem it is. If the rule allows no exceptions, turn it into a hook, meaning code that executes before Claude acts and can stop the action. If the rule is buried among other lines, cut the file down. Shouting is seldom the cure: with current models a plain sentence gets followed, and stacking on "IMPORTANT" or "YOU MUST" mainly leads Claude to over-apply the rule. Word the lines of the CLAUDE.md guidance file plainly.